**How to Build the Clinical Inclusion Criteria with the clinical-trial-protocol Skill**

In the clinical-trial-protocol skill from Anthropic's anthropics/healthcare repository, Step 2 (Clinical Protocol Foundation) directs Claude to write 10-15 numbered, detailed inclusion criteria as Section 5.1 of a draft protocol. The steps below follow the skill's order and dwell on the criteria that describe the patient and the disease.

1. **Pin down the diagnosis in 2-3 criteria.** Say how it is confirmed, whether by histology, imaging or clinical criteria, and name the staging system. Give the required stage or severity, specifying measurable disease if applicable. Add the duration of disease when it is relevant.
2. **Set the age range in one criterion.** The skill's example is "Age ≥18 years and ≤75 years", and the limits need a rationale.
3. **Name a performance status scale and threshold in one criterion.** Performance status rates a participant's functional level. The examples given are "ECOG Performance Status 0-1" and "Karnofsky Performance Status ≥70%".
4. **Cover organ function or laboratory values, then prior treatment.**
5. **Add a minimum life expectancy if applicable.** The sample wording is "Life expectancy ≥6 months per investigator judgment".
6. **Write the contraception and pregnancy testing criteria,** followed by tissue or biomarker requirements if applicable, and then consent and compliance.
7. **Finish with 3-5 criteria specific to this intervention and indication.** The skill suggests measurable disease per RECIST (a set of tumor response criteria), a specific symptom severity, no active central nervous system (CNS) metastases, or being a candidate for a specific procedure.

The finished list is part of a preliminary protocol. According to the skill's disclaimers, it does not substitute for professional biostatistician review, FDA Pre-Submission meetings or legal review.